To debug clumsy product blurbs, the team behind a wine-subscription store has been appending text to a homemade log file beside each Claude request. They would prefer that the blurb writer's traces record content, and that they go to a tracer provider the team picked for this feature.

Both wishes are met by one constructor argument. In the Anthropic PHP SDK, `Client` accepts a named argument called `openTelemetry`. Its `tracerProvider` key selects the OpenTelemetry tracer provider, the object that the client's spans come from, and `contentMode` under `traces` is set to `content` so that content is recorded:

```php
use Anthropic\Client;

$client = new Client(
    openTelemetry: ['tracerProvider' => $tracerProvider, 'traces' => ['contentMode' => 'content']],
);
```

Here `$tracerProvider` is the OpenTelemetry `TracerProvider` instance the team built for blurb writing.